Consider a developer who finds that some piece of the Claude API is undocumented, or not yet supported in the .NET library they use. Working with that piece remains possible through the official client, even though its typing is aimed at convenient use of the documented API. Support for undocumented and not yet supported API functionality is part of the Anthropic C# SDK, installed from NuGet as `Anthropic`.